**Reporting the design space that was really explored**

A trade study should describe the full set of options that were tried, including those whose geometry could not be regenerated. Once a row is deleted, a reader cannot tell a variant that failed from one that nobody ever considered, and the reported design space shrinks below what was explored. For that reason, failed variants always keep their rows in the list of variants that `trade-study-report` reads. This requirement belongs to the variant manifest contract in the claude-for-manufacturing plugin, found in the anthropics/claude-plugins-official repository.